Message threads fit one shape of Claude API code: many calls made over a single history that grows only by appending. A thread lets every call after the first carry just its new messages in place of the whole conversation. Code that rebuilds the conversation history falls outside that shape, and a thread cannot shorten its wait.